Every new agent in Claude Managed Agents on Amazon Bedrock (beta) must identify an IAM role for its sessions to run as. That role applies unless an individual session names a different one. The required field that carries it is `execution_identity`, written `ExecutionIdentity` in C# and Go and `executionIdentity` in Java and PHP.